**The `.env` file of the self-hosted Claude Managed Agents Compose stack**

`.env` holds the secrets that Docker Compose reads for self-hosted Claude Managed Agents, and it sits beside `docker-compose.yml`. If one exists from an earlier run, keep it and skip the command below. Otherwise, create it, then replace `sk-ant-...` with your Claude API key in an editor:

```bash
(umask 077; set -C; cat > .env) <<EOF
CMA_PG_USER=cma_server
CMA_PG_PASSWORD=$(openssl rand -hex 32)
ANTHROPIC_API_KEY=sk-ant-...
CMA_SERVER__API_KEY=$(openssl rand -hex 32)
CMA_STORE__CREDENTIALS_ENCRYPTION_KEY=$(openssl rand -base64 32)
EOF
```